**Microsoft OpenSSH 9.4 as Claude Desktop's usable client**

Microsoft OpenSSH (Win32-OpenSSH) 9.4 or later is what Claude Desktop counts as a usable OpenSSH client on Windows, unless `sshClientPath` is set. The device's security software also has to let the client run. When `sshClientPath` names a program, that program is the one to check. With `sshTransport` set to `system-openssh`, it can also be a client that isn't Microsoft's, although such a client doesn't connect when the setting comes from the Enterprise Admin Console.